**Q: My download from the Claude Files API failed with a 400. Several failures seem to share that status, so how can my code tell them apart?**

Read the response body. For the Download File endpoint (`GET /v1/files/{file_id}/content`, in the beta Files API), the specific error code is the value of `error.details.error_code`. The status alone is not enough, because five codes come with HTTP 400: `claude_code_key_creator_not_member`, `cmek_key_disabled`, `cmek_key_network_blocked`, `file_not_downloadable` and `organization_on_hold`. A sixth, `file_expired`, comes with HTTP 404.

Keep a fallback branch as well. Like every method in the Claude API, this endpoint can also return the general HTTP errors, so those six codes are not the only failures you may see.